A paraplanner notices that the custodian link is down this morning and expects the client document to be full of blanks. In Step 4 of the estate-and-tax-brief skill, from Anthropic's Claude for Financial Advisors plugin, the rule for missing connectors, called the Connector Placeholder Convention, turns on the data and not on the list of sources. If one source is unavailable but another returned an account's titling and beneficiary, the brief carries that value with its source named and no pending marker. Only when none of them returned it, and the advisor hasn't supplied it, is Claude told to say where the data would come from, offer the manual fallback of pasting or uploading the household's account list or titling, and continue to the brief without waiting. The comparison table then shows "— pending [custodian]" for that account's rows.